Kenji, a developer building an ad pipeline, is working in Claude Code and has the `quickdesign` command already installed. He heard there is a hosted connector and asks whether he should switch over to it.

The quickdesign skill in the anthropics/claude-plugins-community repository gives Claude a clear instruction for this case: "Don't push MCP on Claude Code users." When a user is clearly in Claude Code with the QuickDesign CLI installed, the skill says the CLI path is faster and richer. The CLI covers all 25 tools, whereas Phase 1 of QuickDesign's MCP server, the remote endpoint at `https://app.quickdesign.io/api/mcp`, ships only 10. Moving to the connector would leave Kenji with fewer tools than he already has, so under the skill's guidance Claude steers him to keep using the CLI in his session.